With no automatic check to consult and no human statement currently in effect, claude.ai Security posture has no basis for passing or failing a manual control. That is the state of a control whose setting Anthropic is unable to read, for example one kept in another vendor's console, while it lacks an active attestation (a person's recorded statement of the organization's standing). The result assigned in that state has the identifier `not_attested` and the display label Not attested.